How you get access to OpenTelemetry destinations, the settings that route Claude spans to an observability platform, depends on your cloud platform. Users of Claude Platform on AWS reach the Claude Console by signing in through the AWS Console. On Claude Models on Google Cloud (Anthropic managed), an IAM role decides what is allowed. Viewing destinations with the API comes with `roles/claude.user`, while opening the Console to create or edit a destination calls for `roles/claude.admin`.